**Q: After letting everyone experiment with Claude, what did World Wide Technology plan to do next? It sounds like a lot of projects to manage.**

It was a lot: hundreds of Claude uses were running. In Anthropic's case study, World Wide Technology (WWT) stated that its next step was to concentrate on the uses that deliver the most value to WWT and its customers. Marc DeSantis, Senior Director responsible for WWT's AI Center of Excellence, put it this way: "This has been a year-long hackathon, for lack of a better term." He added: "Now we're trying to figure out what levers we pull, what constraints we put in place, and what kind of governance we add to really focus on the efforts that are providing the most value to the organization."